# Four mistaken beliefs about the Anthropic Ruby SDK

**"Refusal fallbacks exist only as a server feature."** A refusal fallback retries a refused Claude API request on another model, and the Ruby SDK offers two routes to it. Where the provider supports it, the beta messages call sends the server-side `fallbacks` parameter. On providers that lack that support, the SDK retries through `Anthropic::BetaRefusalFallbackMiddleware`, and `fallbacks` is omitted from the request.

**"The middleware is attached to a request, with the usual model name."** It is attached when the client is created, and the model it names must be the ID that this provider uses:

```ruby
middleware: [Anthropic::BetaRefusalFallbackMiddleware.new([{model: ...}])]
```

What does travel with each `client.beta.messages` call is the conversation's `Anthropic::BetaFallbackState`, in `request_options: {fallback_state: state}`.

**"A task budget is a top-level argument next to `max_tokens`."** A task budget, which is a token total for a task, lives one level down in `output_config`. It is a beta feature, so the method is `client.beta.messages.create` and the request names the beta. These two arguments set 64,000 tokens:

```ruby
output_config: { task_budget: { type: :tokens, total: 64_000 } },
betas: ["task-budgets-2026-03-13"]
```

**"A 1-hour prompt cache needs a different cache type."** The type remains `"ephemeral"`. The time to live (TTL) is one more key in the same `cache_control` marker:

```ruby
cache_control: { type: "ephemeral", ttl: "1h" }
```